# Decision guide: finding connector file text in Compliance API transcripts

Claude can, in some organizations, keep connector text in a file so that it is not written in the conversation. The Compliance API normally restores it as additional `text` entries that close the `tool_result` block. These questions settle how a transcript scanner should look for them. The session endpoints are limited to Claude Enterprise organizations.

**Which kind of record are you reading?**

| Record | Default size of each entry | Parameter |
| --- | --- | --- |
| Remote session messages | 10,000 bytes | `tool_result_max_bytes` |
| Chat messages | 10,000 characters | `tool_result_max_chars` |
| Local session transcripts | No entries are included | Not applicable |

A remote session is one returned under `/v1/compliance/apps/sessions/remote`, and a local session is one that runs on a user's machine. The parameter name and unit differ between remote sessions and chats, so a shared client needs separate settings.

**Which blocks should the scanner read?** Message `content` consists of `text`, `tool_use`, and `tool_result` blocks. Cover the inputs of tool calls as well as their results.

**Is the default length enough?** For more of each entry in a remote session, pass `tool_result_max_bytes=-1`.

**Does the result show only a path and a brief preview?** The connector's result was then saved to a file. Look at the end of the result for one or more entries that open with `[Text from file <path>]`, each followed by saved text. They may be absent, for instance when the result was too long to display in the conversation.